The quick start for Brand Voice, Tribe AI's plugin for Claude Cowork, has five steps:

1. Install the plugin and open Claude Cowork.
2. Connect at least one platform, with Notion recommended.
3. Run `/brand-voice:discover-brand`, so Claude searches the connected knowledge bases for brand materials.
4. Run `/brand-voice:generate-guidelines` to produce durable guidelines from the discovery report.
5. Use `/brand-voice:enforce-voice` for customer-facing content.

Users who prefer can point Claude at specific documents instead.